Consider a tool that spends a long time rebuilding a search index on a private Model Context Protocol (MCP) server. Its author should make sure that starting the rebuild again is harmless, because the first call from claude.ai might be interrupted partway. Making long-running tools safe to repeat is a best practice for servers reached through a Claude Enterprise MCP tunnel.